**Glovo in Claude: I can narrow results by price and store, and see what's in stock now, right?**

Right. According to Glovo's listing in the Claude marketplace, you can refine results in five ways: by budget, by brand, by features, by ratings and by your preferred stores. You can also view three kinds of information: live availability, prices and store details. As an example, someone looking for electronics could ask Claude to keep the Glovo results under a set budget and limit them to one brand or a favorite store, then check the prices and whether the items are currently available before deciding to order.